# Predict the result: four `multiagent` values

In Claude Managed Agents (beta header `managed-agents-2026-04-01`), the CreateAgent body can include a `multiagent` object of type `multiagent_20261001`. Its optional members are `workflows`, `subagents` and `advisor`, each set to `{type: "enabled"}` or `{type: "disabled"}`. Decide what each value does before reading the answer.

**Case A**

```json
{ "type": "multiagent_20261001" }
```

Defaults apply to all three members. Both `workflows` and `subagents` are enabled, and `advisor` is disabled.

**Case B**

```json
{
  "type": "multiagent_20261001",
  "subagents": {
    "type": "enabled",
    "predefined_agents": [
      "agent_abc123",
      { "type": "agent", "id": "agent_def456", "version": 4 },
      { "type": "self" }
    ]
  },
  "workflows": { "type": "enabled" }
}
```

The value is valid. The roster in `predefined_agents` uses all three entry forms: a string ID, an `{type: "agent", id, version?}` object whose `version` may be dropped, and `{type: "self"}`. It uses 3 of the 20 permitted entries. Enabled `workflows` can take such a list as well. Because `inline_agents` is unspecified, it is enabled.

**Case C**

```json
{
  "type": "multiagent_20261001",
  "workflows": {
    "type": "enabled",
    "predefined_agents": [],
    "inline_agents": { "type": "disabled" }
  }
}
```

The API returns a 400. Disabling `inline_agents` alongside an empty `predefined_agents` list is rejected, and the rule is the same for enabled `subagents`. Either add a roster entry or leave `inline_agents` at its default.

**Case D**

```json
{ "type": "multiagent_20261001", "advisor": { "type": "enabled" } }
```

A required field is missing, since an enabled `advisor` needs a `model`.

An agent that already exists can show the older `coordinator` type in place of `multiagent_20261001`. The defaults and rules in these four cases describe the newer type.